**Q: A colleague says Claude Code 2.1.30 cut memory use by 68% across the board. Is that accurate?**

Not as stated, because the figure is narrower than that. Claude Code 2.1.30 improved memory usage specifically for `--resume`, the flag used to return to an earlier session, and the changelog reports the 68% reduction for users with many sessions. It is not a claim about the tool's memory use in general. The saving came from replacing the session index with lightweight stat-based loading and progressive enrichment. An accurate version of your colleague's claim would be that `--resume` used 68% less memory for people who have many sessions.